For a Claude Code session behind the self-hosted Agent Proxy, allowing a host takes two steps: add it to a bundle, which lists allowed domains and credentials, and confirm that the bundle applies to the session in question. Do this only for hosts that sessions are meant to reach. A host absent from every applicable bundle is one cause of a 403 whose body begins with `request blocked: no rule allows host`.